**Which lessons deal with automating Claude Code?**

*I'm comfortable running Claude Code by hand, and now I'm curious about scheduling and GitHub workflows. Does the Claude Academy course touch on any of that, or is it all interactive use?*

Head to "Automate repeat work", the third teaching section of Claude Academy's "Claude Code in action" course. Two lessons make up that section. The first is "Scheduled tasks and headless", which matches your scheduling question, and the second is "GitHub Actions and Code Review", which is the one for GitHub. In the course outline, "Automate repeat work" falls after "Configure Claude" and before "Verify and share".